**Upload or paste: handing Anthropic your tunnel's CA**

Having generated `data/ca.crt` in the manual Docker Compose flow for MCP tunnels on Claude Platform (research preview), you can submit it in two ways. Pasting the file's contents works, and so does uploading it through **Choose file** in `.pem`, `.crt` or `.cer` form. Until a certificate is registered, the tunnel's name carries a **Needs certificate** badge. Both options open from **Add certificate**, found under **Certificates** on the tunnel detail page in the Claude Console.